A `created_at` equal to an attestation's `attested_at` identifies the activity that was missing from your store, and once it arrives you swap it in for the stand-in record (placeholder) you were holding. To look for it, read the Compliance API's Activity Feed again from the control's newest stored activity, or from `attested_at` inclusive if nothing is stored for that control. These steps belong to row 10 of the daily Security posture check's decision table, where the response shows an attestation that your stored activities do not cover.